**Q: I work mostly on media pipelines. My understanding is that Zoom's Meeting SDK for Web runs on WebRTC with H.264 video and Opus audio. Have I got that right?**

Yes. The Meeting SDK web reference in the partner-built Zoom plugin for Claude states that the Zoom Meeting SDK for Web uses WebRTC for real-time communication. Its codec support is H.264 for video and Opus for audio, and there is one more that you didn't mention: VP8 serves as a fallback. The reference also names three areas with optimizations, which are HD video at 720p/1080p, low-latency audio and adaptive bitrate.